A product counsel receives a finished gap analysis from a colleague and would like to quote its statute references in advice to the business. She wonders whether they are safe to rely on as written.

Output from the reg-gap-analysis skill, in the privacy-legal plugin of Anthropic's claude-for-legal repository, closes with a citation-verification note that answers her. The note says the citations "were generated by an AI model and have not been verified against a primary source," and it warns that "AI-generated citations are sometimes fabricated or misquoted."

Before relying on any regulation, statute, guidance or enforcement action, she should check it for accuracy and current status against a legal research tool: Westlaw, her firm's research platform or the issuing authority's website. Source tags such as `[web search — verify]` show where each citation came from. Those with `verify` tags carry higher fabrication risk and should be checked first.